**MailProbe: an email verification plugin for Claude**

MailProbe is a plugin in the Claude marketplace. Its listing summarizes its purpose as "Verify email addresses in real time from your assistant," meaning that a user can have addresses checked from the assistant they are already working in.

The listing names the areas that verification covers:

- **Deliverability**, the question of whether mail can reach an address.
- **Disposable addresses**, a term for temporary, throwaway mailboxes.
- **Role addresses**, which belong to a function or team rather than to one individual.
- **Typo fixes**, the correction of mistyped addresses.

Two further claims in the listing describe how the service operates. The first reads "Nothing is sent to the address," so the mailbox under examination receives no message from MailProbe. The second reads "Hosted in the EU." Both are statements that the MailProbe listing makes about its own product.

Under the heading "What's included," the plugin has two parts with nearly identical names. Mailprobe, with a capital M, is the connection, and it connects to api.mailprobe.dev. The part named mailprobe, written entirely in lowercase, is a skill whose stated job is to "Verify email addresses with the MailProbe tools." The marketplace page offers the plugin through a link labeled "Add to Claude."